**Q: Claude Code installed fine, but it doesn't seem to recognize my subscription and keeps sending me back to the login screen. Is this a bug report for GitHub?**

Those symptoms point to your account and not the install, so the place to go is Anthropic support. Account problems include a login loop, a subscription that isn't recognized, and a disabled organization. The steps for contacting support are in the "How to get support" article:

https://support.claude.com/en/articles/9015913-how-to-get-support

For problems with the install itself, the other options apply: the Claude Code GitHub issues page for known issues or a new report, `claude doctor` for a diagnostic report when `claude --version` works, and `/feedback` when you can start a session.